**Q: My Python setup call below succeeded, but Claude isn't in the Slack channel. Did something fail silently?**

```python
channel = client.beta.organization.claude_tag.slack_channels.create(
    slack={"workspace_id": "T01ABCD2EFG", "channel_id": "C05HJKL6MNP"},
    settings={"instructions": "Answer in the language of the question."},
)
```

That result is expected. In the Claude Tag API, the beta that Claude Enterprise organizations use to configure Claude in Slack, setting up a channel does two things: it gives the channel an ID in the API (an `slch_...` value) and it stores the settings you sent.

Adding Claude to the channel in Slack is not part of setup. A successful `slack_channels.create` response tells you the configuration is stored, so don't treat it as proof that Claude has joined the channel.